**Q: What's the procedure in single-agent-loop-kit when calling a subagent as a tool scores worse than the handoff did? And when do you give up on it?**

Step 4 of the skill in Anthropic's single-agent-loop-kit starts with the traces, which are read before anything else. A fix is then recommended. Only if the person agrees is the fix made, and the eval is rerun as the next variant.

If the tool version is still worse after that fix, the skill recommends reverting to the handoff and noting in `PLAN.md` what the tool version lost on. The person makes the call on the revert as well. Variants are compared against the last one that was kept:

```bash
python3 <skill folder>/scripts/compare.py .claude/hillclimb/<flow> <last kept variant> <this variant>
```